# Briefing: server headers and CSP for a Zoom Video SDK web app

**For:** whoever configures the web server behind a Zoom Video SDK app.
**Based on:** the troubleshooting guide in the Zoom plugin for Claude, in the anthropics/knowledge-work-plugins repository.

**Cross-origin headers.** SharedArrayBuffer, whose absence is one cause of HD video failing, depends on two response headers known together as COOP/COEP:

```
Cross-Origin-Opener-Policy: same-origin
Cross-Origin-Embedder-Policy: require-corp
```

Front-end code can confirm the result by evaluating `typeof SharedArrayBuffer === 'function'`.

**A side effect to expect.** Those same headers block Zoom telemetry, so developers may see CORS errors to `log-external-gateway.zoom.us` in the console. According to the guide they have no impact on functionality and can be ignored. It adds that repeated ones count as noise unless actual join or media API failures accompany them.

**Content Security Policy (CSP).** On Firefox, a session may join while its audio and video stay flaky or blank. The guide traces this to a CSP that blocks the WebAssembly execution used by `js_media.min.js`. Three settings resolve it. First, `script-src` must include:

```text
'wasm-unsafe-eval' 'unsafe-eval'
```

Second, the required Zoom domains must remain in `script-src`. Third, the policy must allow `worker-src blob:`.

**Firefox issues with other remedies.** Two more Firefox entries in the guide are solved in the browser. Virtual background needs Firefox 90+, so older installs have to be updated. Firefox also has some WebRTC issues, for which the advice is to use Chrome if it is critical.